Get Service Account, the Claude API endpoint that fetches a service account (a named non-human identity) by ID, can be called with curl:

```bash
curl https://api.anthropic.com/v1/organizations/service_accounts/$SERVICE_ACCOUNT_ID \
    -H 'anthropic-version: 2026-10-21' \
    -H "Authorization: Bearer $ANTHROPIC_API_KEY"
```

`$SERVICE_ACCOUNT_ID` holds the `svac_...` ID. The variable name `$ANTHROPIC_API_KEY` is misleading here: the bearer value must be an OAuth access token with the `org:admin` scope, because the endpoint does not accept Admin API keys.